Equibles, the stock research plugin in the Claude marketplace, ships with a connector that is also called Equibles. Under "What's included," the listing describes this connector as connecting to mcp.equibles.com. It is one of two components shown there; the other is a skill named "equibles", which is meant to be loaded before the first Equibles MCP tool call in a conversation.